A real estate agent has two requests for Claude: look up a lead in her CRM, then add a new contact. She asks whether these are the same kind of operation once Zapier is in the middle.

They are handled by two different tools on the Zapier MCP server, as listed in the Zapier reference of the build-connector skill in Anthropic's Small Business plugin. `execute_zapier_read_action` runs a search or read action, which fits the lead lookup. `execute_zapier_write_action` runs a write or create action, which fits the new contact. The reference marks the write tool as having real, often irreversible side effects, and for that reason every write gets an approval gate. The agent's lookup runs as a read, while adding the contact waits for her approval.